**I'm new to Claude Enterprise reporting and learn best from numbers. How would the totals differ between a project-only tag report and one that includes chat tags?**

Take a claude.ai project whose `cost_code` tag is `CC-4410` and whose cost is $200 USD. Add a chat outside that project, tagged with the same `CC-4410`, that costs $50 USD.

A Usage and Cost Analytics API report with chat and session tags adds both, so `CC-4410` totals $250 USD. A report by project tag shows $200 USD for `CC-4410` and lists the rest, including that $50, with no value. Chat and session tags are labels for work outside projects, and reports that count them are in beta for eligible Claude Enterprise organizations.